A car dealership's inventory agent carries a lot of supporting machinery from its time on Claude Opus 4.8: a long checklist of rules, a helper tool that splits tasks into steps, and a second pass that rechecks answers. The developer plans to carry all of it over to Claude Fable 5 unchanged.

There are two reasons to review it first. Claude Fable 5 has several behavioral differences from Claude Opus 4.8, so prompts or scaffolding (the code and tools around the model) might require updates. Longer turns on hard tasks at higher effort settings are one example. Claude Fable 5 is also generally more capable than prior models on almost all tasks, and a gain of that size is a good occasion to re-evaluate which instructions, tools, and guardrails are still needed.

The checklist, the helper tool, and the second pass each merit a test.